# Worked example: one session across a Modal sandbox restart

A developer has deployed the research agent from Anthropic's claude-cookbooks repository to Modal with `modal_app.py` and wants to hold a conversation with it in a session called `demo-1`.

The deploy output supplies two lines, `url:` and `token:`. The developer saves the first as `MODAL_URL` and the second as `MODAL_TOKEN`. Since the tunnel URL is public, the server protects the messages endpoint with the bearer token. `/health` is the only endpoint that answers without it.

The first turn is a POST to `$MODAL_URL/sessions/{session_id}/messages`. It carries an `Authorization` header with the token, a `Content-Type` of `application/json`, and a body whose `prompt` field holds the question:

```bash
curl -N -X POST "$MODAL_URL/sessions/demo-1/messages" \
  -H "Authorization: Bearer $MODAL_TOKEN" \
  -H 'Content-Type: application/json' \
  -d '{"prompt":"What are the latest AI agent trends?"}'
```

The endpoint creates a session that does not exist yet and resumes one that does, so this call creates `demo-1`. The event stream that returns holds only the new turn's events, not the history.

Suppose the sandbox now restarts. The transcript of `demo-1` survives, because `modal_app.py` mounts a `modal.Volume` at `/data` by default. That path is the default value of the `CLAUDE_CONFIG_DIR` environment variable, and the cookbook's Tier 1 deployment on local Docker persists sessions the same way. A later POST that names `demo-1` resumes the existing session.